**How do I turn on caching for what the advisor reads?**

*My agent consults the advisor many times in a conversation. Where's the setting to cache the advisor's own prompt?*

It is a field named `caching` on the tool definition. With the beta advisor tool (header `advisor-tool-2026-03-01`) on the Messages API, that field enables prompt caching of the advisor model's transcript across calls inside one conversation. In Python:

```python
tools = [
    {
        "type": "advisor_20260301",
        "name": "advisor",
        "model": "claude-opus-5-6",
        "caching": {"type": "ephemeral", "ttl": "5m"},
    }
]
```

This layer is independent of the executor-side cache, where `cache_control` breakpoints apply to the prompt of the model doing the task.